# Engineer's log: moving a chat backend to Claude Fable 5.2

*An illustrative log. The backend ran on Claude Fable 5 and assembles its own Messages API `messages` array.*

**Monday.** Claude Fable 5.2 runs a prefix check: a `thinking` block sent back is valid only if the `system` prompt, `tools` and messages before it are unchanged. To see whether we edit history, I ran a session on `claude-fable-5-2` with the `thinking-binding-controls-2026-08-01` beta header and `prefix_mismatch_behavior: "drop_block"`, logging `input_transformations`.

**Tuesday.** The log held `prefix_binding_mismatch` entries, and each one needs a fix. I traced them to three places: we rewrite `system` mid-session, we swap `tools`, and we delete old turns on the client.

**Wednesday.** The history is now append-only. `system` and `tools` are set once at session start. Trimming moved to the server, where compaction and context editing are the options. Mid-session changes go out as `role: "system"` messages; I first confirmed that our platform offers mid-conversation system messages, since availability is per platform.

**Thursday.** We picked the production setting. A colleague suggested leaving `"drop_block"` on permanently, but it is a stopgap for use while edits get fixed, and dropping blocks can raise output tokens. A mismatch now can only mean a bug in our code, so we kept the default, `"error"`, and we monitor the 400 errors. Had we stayed on `"drop_block"`, the thing to watch would be the `input_transformations` entries.

**Friday.** Tuning remains. I reran the effort sweep, comparing effort levels on our own evals, and took fresh cost and latency baselines. Next is a review of the system prompts, skills and other instructions that were designed for earlier models.